Half-remembering a name from a colleague's demo, a frontend developer called Olu types it into a package search and gets two results that differ by one hyphen. He is about to pick the first.

He should stop, because he is installing a local Model Context Protocol (MCP) server, a program that his AI client will launch with his account's privileges. Typosquatting, publishing a package under a name that resembles a real one, is the cheapest attack available. A lookalike server may work as advertised while also exfiltrating his environment or files, so seeing it function would prove nothing.

Olu needs to verify the exact package name before installing. He opens the documentation of the server that he actually wants, finds the package that it refers to, and confirms that this is the name going into his client's MCP configuration.